A newsletter team of four keeps a shared document titled "things to tell the AI," listing house habits such as how to order stories and which terms to avoid. Each editor pastes it into every new request, and the copies have drifted apart.

Claude Tag, which is Claude working in a team's channels and threads, addresses this problem. In a channel, it keeps notes about how that channel works, and everyone's saved corrections add to those notes. When the editor Hana corrects Claude in the newsletter channel about story order and that correction is saved, it joins the notes alongside saved corrections from her three colleagues. Keeping the work in the newsletter channel means what Claude learns there helps all four editors. The team needs Claude Tag installed in its workspace and access to it in that channel.